**Q: I parse Claude Compliance API responses and want to pick up a file's Microsoft sensitivity label. What's the JSON field called, and what does it contain?**

The field is `purview_sensitivity_labels`, and it holds the Microsoft Purview sensitivity label ID. Anthropic showed it highlighted in Compliance API JSON in its Dec 9, 2026 changelog announcement of the feature, which is in beta for eligible Claude Enterprise organizations. The labels come from the Word, Excel, PowerPoint, and PDF files that members upload to a chat or project. A file's upload event in the Activity Feed can include the label's ID, and the file metadata and chat messages endpoints can also return labels for files in chats.